Shelf cards at a wine merchant are generated in TypeScript with Claude Sonnet 5.6 and `client.messages.parse()`, which validates a reply against a schema. The developer plans to let Claude search the web for vintage details and asks whether the call can stay as it is.

It should change. In the TypeScript and Python Claude SDKs, `messages.parse()` reads the first `text` block of the response. Structured-output JSON is read from the last `text` block, so a request that uses server tools such as web search goes through `messages.create()` instead.

The revised call puts the schema in `output_config: {format: {...}}`. The code then confirms that `stop_reason` is `end_turn`, picks the last `text` block in `content`, parses it and reads values by key. On Claude Sonnet 5.6 and Claude Opus 5.6, web search works with structured outputs, though the JSON carries no citations.